`showNotificationPreviews` is the Claude Code setting that chooses whether desktop notifications preview the conversation. It has global config scope, which means it belongs to the short group of keys that Claude Code keeps in `~/.claude.json`. It does not go in a settings file such as `~/.claude/settings.json`, `.claude/settings.json` or `.claude/settings.local.json`.